For months, a property-listings site has kept its Anthropic Python SDK on a 0.x release, taking small updates without reading anything. The service turns agents' rough notes into listing descriptions through the Claude API. Now 1.x is on the to-do list, pencilled in as another five-minute bump.

This update is of a different kind. Going from 0.x to 1.x crosses a major version of the package, and it comes with breaking changes, so code written against 0.x should be checked before the new version ships.

Anthropic records those changes in `MIGRATION.md`, on the `main` branch of the `anthropics/anthropic-sdk-python` repository on GitHub:

```
https://github.com/anthropics/anthropic-sdk-python/blob/main/MIGRATION.md
```

The team should read the list, search the listings service for each affected pattern, and size the ticket from what turns up. The guide covers the Python SDK's 0.x -> 1.x step specifically.